**What happens after a long break from contributing to MCP**

Stepping away from the Model Context Protocol (MCP) project has different consequences by role. A Maintainer has the longer window, 6 months without contributions, but the higher cost: once Core Maintainers have reviewed the case and the change is made, merge rights end, and coming back means redoing security and governance onboarding. A Member can be affected after 3 months without contributions, and returns by way of a simplified re-familiarization. In both cases the move may happen and is not stated as automatic. SEP-2148, the Final MCP Contributor Ladder dated 2026-01-15, calls the resulting status emeritus.